The Protiviti survey cited in Anthropic's Code Modernization Playbook includes figures on technical debt for specific industries. Among biotechnology organizations, 82% cited technical debt as a blocker to new feature development, and among financial services organizations, 78% did. The playbook calls these industry numbers "much more stark" than the survey's broader finding that nearly 70% of organizations see technical debt as a primary inhibitor of innovation.